**Q: curl one-liner for pulling a work item from a self-hosted environment? Direct Claude API, no cloud platform.**

This calls the beta Get Work Item endpoint on `api.anthropic.com`:

```bash
curl https://api.anthropic.com/v1/environments/$ENVIRONMENT_ID/work/$WORK_ID \
    -H 'anthropic-version: 2026-10-21' \
    -H 'anthropic-beta: managed-agents-2026-04-01' \
    -H "Authorization: Bearer $ANTHROPIC_API_KEY"
```

Set `ENVIRONMENT_ID` to the environment's ID and `WORK_ID` to the ID of the work item, which is a unit of work in that self-hosted environment. `ANTHROPIC_API_KEY` has to hold a Claude API key, sent as a bearer token. The endpoint rejects the environment key and the work item's `secret`, so neither belongs in that variable. A successful request returns a `BetaSelfHostedWork` object with detailed information about the item.